Before each morning standup, Arjun scrolls through the previous day's commits and the issue list, typing notes by hand. He wants that digest produced for him.

A scheduled Claude Code GitHub Action workflow covers it. The cron value `0 9 * * *` means 09:00 UTC each day, and `claude_args` selects `claude-opus-5-5` and allows two GitHub MCP tools. Claude reads commits and issues through the GitHub API with those tools, so no checkout step is needed. GitHub runs scheduled workflows only from the default branch and, in public repositories, disables the schedule after 60 days without repository activity.

```yaml
name: Daily Report
on:
  schedule:
    - cron: "0 9 * * *"
jobs:
  report:
    runs-on: ubuntu-latest
    permissions:
      contents: read
      issues: read
      id-token: write
    steps:
      - uses: anthropics/claude-code-action@v1
        with:
          anthropic_api_key: ${{ secrets.ANTHROPIC_API_KEY }}
          prompt: "Generate a summary of yesterday's commits and open issues in ${{ github.repository }}"
          claude_args: |
            --model claude-opus-5-5
            --allowedTools "mcp__github__list_commits,mcp__github__list_issues"
```